The head of customer success at a fitness-app business has old customer profiles that were written in a brainstorming meeting and describe people nobody on her team has ever met. She wants Claude to replace them with personas grounded in what customers really do, and she needs to know what material to hand over. Claude should get data that reflects real behavior: customers' own descriptions of their problems, the support questions they ask most often, the peak times when they seek help, the features they mention and the ones they never bring up, and the way they talk about competitors' solutions. With that input, Claude can build personas on actual behavior instead of assumptions, so she collects those records and gives them to Claude along with her request.